An incident responder needs an automation that reaches outside the security platform. It should check a suspicious file with a scanning service, post to the team chat, page whoever is on call, and run a short piece of custom logic along the way.

The CrowdStrike Falcon Fusion plugin in the Claude marketplace lists two features for this among the adjacent concerns it handles. One is HTTP actions, which are workflow steps that call external APIs; the listing names VirusTotal, Slack and PagerDuty, and says these actions use credential config references. The other is inline Python scripts, which run directly in the workflow engine. She describes the Falcon Fusion workflow, including the outside calls and the custom step, and Claude authors the YAML, validates it, imports it and releases it.